**Pausing a rake task until the batch is ready**

*Our nightly rake task creates a Claude API Message Batch, and the next step needs the output. I was checking `batch.processing_status` on the object I got from `create`. How should the wait look in Ruby?*

Fetch the batch again on every check with `client.messages.batches.retrieve(batch.id)`, and sleep between attempts. One line does it with a 60-second pause:

```ruby
sleep 60 until client.messages.batches.retrieve(batch.id).processing_status == :ended
```

The task blocks there until the status is `:ended`, and then you can read output with `results_streaming`. Two cautions apply in the Claude Ruby SDK. The status is a Symbol, so writing `"ended"` never matches. A batch can also take up to 24 hours, so store `batch.id` before you start waiting.